**The chain of reasoning behind Kai's platform**

The claude.com case study of the cybersecurity startup Kai presents its choices as a chain, with co-founder and CTO Damiano Bolzoni explaining each link.

**The bet.** Kai held that countering AI-enabled attacks meant collapsing and replacing the fragmented security tool stack, not layering AI over it. Many platforms carry architecture decisions from before the AI era. "For us, there was no before," Bolzoni said, since Claude and frontier models already existed when Kai was conceived and built.

**The goal.** Kai wanted every phase of Continuous Threat Exposure Management (CTEM), the identify, prioritize, validate, and remediate cycle, to run autonomously at attacker speed and senior-analyst accuracy. Distilling intelligence from unstructured data at scale stood in the way, so Kai required a model able to yield analyst-grade intelligence across millions of signals without losing accuracy.

**The stakes.** One model error at Kai's scale spreads through the pipeline, leaving a real vulnerability unremediated or an asset misattributed. CISOs who spoke with Kai, Bolzoni said, would not act autonomously on findings from a system unable to match their best analysts.

**The access path.** Kai builds for Fortune 500 and Global 2000 enterprises, whose vulnerability data, asset metadata, and environment context come with hard requirements on where they go and who can access them. Kai chose Amazon Bedrock to reach Claude. Bolzoni said its access controls, monitoring, and compliance framework made autonomous execution at enterprise scale "something our customers could approve, not just evaluate."

**The effects.** Existing identity, access control, and logging patterns freed evaluation time for testing model quality on real workflows, not procurement and security setup. "Using fewer vendors means leaner infrastructure and tighter control over how customer data is handled," Bolzoni added.